The skill vocal-accompaniment-megascenes is part of Song Generator, a Claude marketplace plugin made by MegaScenes. Its description begins with the condition for using it: "Use when the person wants to mix their own voice recording with accompaniment audio and adjust levels". In that situation, the skill directs Claude to create the finished file with MegaScenes and then give the person the file link for it.